**After a `ramp_limit_exceeded` 429 from the Claude Messages API, can my workers retry right away and resume at full speed?**

No. That code means you hit a ramp limit, the cap on how fast your organization's token usage on a model can grow. Recover in three stages:

1. Wait at least as many seconds as the `retry-after` header specifies before you retry.
2. Hold traffic at a level where requests succeed.
3. Raise traffic by no more than one step per minute. The step is the amount you can go above your recent per-minute peak, and the error message usually states it.

If those workers run a scheduled or bulk job, change how the job begins as well. Start it at a low rate and spread requests evenly instead of sending everything at once.